Complex planning was the capability that decided which AI model the neobank bunq would adopt for its support work. Its support scenarios call for reasoning through several steps without losing the precision that agentic workflows, where AI and code work together, depend on. Extensive A/B testing showed one model consistently excelling at this, according to Anthropic's customer story on bunq, and that model was Claude. "When we benchmarked the best models, Claude came out on top," said the bank's Machine Learning Engineering Lead.